At 24pt and above, text is treated as a heading and receives Poppins, the font Anthropic's brand uses for headings. Lora, the brand's other font, goes to body text. This size-based rule belongs to the feature called "Smart Font Application" in the brand-guidelines skill, which Anthropic publishes at `skills/brand-guidelines/SKILL.md` in its GitHub repository anthropics/skills to give artifacts the company's look-and-feel.